Family-history summaries in a genealogy app come from Claude, and a Java test there never gets as far as the network. The developer left out the user's text on purpose, and the line that finishes the builder throws an `IllegalStateException`.

That is the normal behavior of the Anthropic Java SDK: `build()` throws this exception when a required body parameter or property is unset. If the gap is an accident, setting the value fixes it. For a deliberate gap, pass `JsonMissing.of()`, from `com.anthropic.core.JsonMissing`, to that parameter's builder method.

```java
import com.anthropic.core.JsonMissing;

MessageCreateParams incomplete = MessageCreateParams.builder()
    .model(Model.CLAUDE_OPUS_5_6)
    .maxTokens(1024L)
    .messages(JsonMissing.of())
    .build();
```

Only some required parameters can be omitted this way. On a Messages request, `create()` and `createStreaming()` throw an exception when `model` or `maxTokens` is omitted, and `createStreaming()` also throws when `messages` is.